Amazon Bedrock API key is AWS's name for a bearer token. With one, you can call Claude in Amazon Bedrock on the `bedrock-mantle` endpoint and skip signing requests with AWS credentials. It sits last in preference among the three authentication paths, behind the Bedrock service role and IAM assumed roles. Use it when your software can't sign requests.